**Q: I've done books for freelancers for a while and skimmed the tax-season-organizer example. It looked like the federal bracket gets applied straight to the whole annualized profit. Did I read that correctly?**

Not quite, because a deduction comes first. In the quarterly estimate example of the tax-season-organizer skill, from Anthropic's Small Business plugin, half of the self-employment tax is deductible. That half is subtracted from annualized net profit to get adjusted net income, and the assumed federal bracket is applied to the adjusted figure.

With self-employment tax at USD 20,064, the deductible half is USD 10,032:

```
Adjusted net: USD 142,000 − USD 10,032 = USD 131,968
Federal tax:  USD 131,968 × 22%     = USD 29,033
```

The 22% bracket is an assumption that the example asks the user to confirm with an accountant.